**Why a self-hosted worker can lose its work item**

A beta self-hosted worker in the Anthropic TypeScript SDK can lose the work item for a managed-agents session if the event loop is held up by a custom tool. Synchronous calls such as `execSync` or `fs.readFileSync` block the loop, and so does a long CPU-bound computation. There are two remedies: replace synchronous calls with awaited async APIs, and hand heavy computation to a worker thread or a child process. The place to apply them is the custom tool's `run` function.